Between messages to a woodworking coach, a hobbyist walks off to cut, glue and clamp. By the time the next question arrives, the Claude API prompt cache has often expired and the conversation is written afresh.

Loops that wait on humans are what the 1-hour cache duration is for. Its write costs 2x the base input price, against 1.25x for the default duration, so it pays only through the misses it prevents. If users usually disappear for more than an hour while glue sets, it costs more than the default.

For pauses well short of an hour there is a third option: a keep-alive request sent with `max_tokens: 0`. It can beat the longer duration, more so where the model's cache reads are cheapest. Decide from the distribution of start-to-start gaps between requests, not from their average.